**Q: Will Runway Agent ever keep working without me starting each job?**

Runway plans for that. According to Anthropic's customer story, Runway's next step is to let Runway Agent, its Claude-powered creative agent, carry jobs forward on its own, and the first case will be ads that refresh on a schedule. The story presents this as a plan, not as a feature that had already shipped. Ads became one of the biggest uses of Runway Agent faster than Runway expected, and the story notes that ads wear out quickly and that brands need more new ones to test than most teams can produce.